Screenshots of a multi-step wizard are hard to review, so the developer of a surf-forecast newsletter generator wants one command he can paste into a pull request description when creating the AWS key for Claude.

The AWS CLI handles this for customer-managed encryption keys (CMEK), the feature that lets Claude use a key in your AWS KMS. He first saves the CMEK key policy, with his AWS account ID and Anthropic organization ID filled in, as `key-policy.json`. Then he runs:

```bash
aws kms create-key \
  --region <REGION> \
  --description "Anthropic CMEK" \
  --key-usage ENCRYPT_DECRYPT \
  --policy file://key-policy.json
```

`<REGION>` becomes the key's region; any AWS commercial region works, and `us-east-2` has the lowest latency. The `--policy` flag points at the saved file. From the output he copies `KeyMetadata.Arn`, which the person adding the key in Claude needs.